Memory stores are collections of text documents, and a Claude Managed Agents agent has both read and write access to them. Their purpose is persistence: information kept in a store carries across sessions. They are also usable with self-hosted sandboxes, the sandboxes on your own infrastructure that run the agent's tool calls. In that arrangement your worker handles the transfer in both directions, downloading the memory store into the self-hosted sandbox and syncing it back to the store.